# What remains of Claude for Government Web after its retirement

Claude for Government Web was the browser-based app that agencies used before moving their people to Claude Desktop connected to Claude for Government. The web app is retired and users can no longer open it, but its content has not disappeared. Anthropic holds on to the conversations, projects, and files created there, and it does so in order that users can bring them over with the Claude for Government Web import, the Claude Desktop feature that copies a person's own conversations and projects from the old app.

Retention and access are separate matters, and three limits shape what an agency can actually get back.

The first concerns completeness. An import does not reproduce everything a person did in the web app. Files that the user added to a colleague's project are one example of data that it leaves out, so an imported history should not be treated as a full record.

The second concerns administrative data. Claude for Government gives administrators a Compliance API, which feeds events to a SIEM or log tool, and an Analytics page. Activity that took place in the web app appears in neither of them. As a result, administrators have no way to download the web app's audit events or its usage figures.

The third concerns time. How long an agency's web app data is kept is a question for the agency's Anthropic representative. An administrator who is planning the schedule for the move should ask the representative directly and should not assume a retention period.